`--token-version` is a change-detection string accepted by `setup init`, the command that initializes an MCP tunnel on Claude Platform (research preview) and retrieves its tunnel token. It has no default. Running `setup init` again with a new value triggers rotation of the tunnel token. The Helm chart and the Docker Compose example both pass `1` as the initial value.